In code review for a carpool cost-splitting app, one line stands out: if the authorization URL contains `idp_hint=claude`, the server labels the caller "trusted" and approves access with no further question.

That line has to go. In signing in with Claude, which is in beta, Claude adds `idp_hint=claude` to the request it sends a connector's authorization server when a person picks **Continue with Claude**. The parameter asks the server to skip its login form. Anyone can add the same text to a URL, so it proves nothing about the person or about the OAuth client that sent the request. The carpool app therefore always shows its permission screen, the page where a person allows an OAuth client to access their account. There the rider can see which client is asking, in case it isn't Claude.